**Q: I picked three plugins in the Claude Code `/plugin` menu, and it closed with "Couldn't install" and some text in brackets. Did any of them go through?**

None of them did. Claude Code shows `Couldn't install: <plugin> (<reason>)` or `Failed to install: <plugin> (<reason>)` as a summary when you selected plugins in the `/plugin` menu, nothing from that selection installed, and the menu closed.

The text in parentheses is the cause, and the fix is to resolve whatever it names. One caution applies: some reasons appear shortened to their first line. If the summary ends with `Installing a plugin from its details (Enter) in /plugin shows its full error.`, you're seeing only part of the reason and should install from the plugin's details view to read the rest.